**Timeline: scoping, generating and following up on a tiered science lesson**

The science reference of Anthropic's `k12-lesson-differentiation` skill (repository anthropics/k12-teacher-skills) gives Claude instructions for several moments in a differentiation request.

**Before generating.** Rule R8 covers scope and defaults. When the teacher has not specified tier scope, Claude is to ask a single combined question: whether below / at / above grade-level tiers are the right three, and whether there are specific learner needs, such as ELL (English language learner) levels or IEP (Individualized Education Program) goal areas. When scope is already specified, Claude is to apply defaults silently and proceed.

**While designing.** Unspecified choices take four defaults. Tiers are below / at / above. Universal Design for Learning (UDL) features, namely CER (claim, evidence, reasoning) sentence supports and a vocabulary glossary, go in all three student worksheets, not just the Below one. Scope is the full lesson, meaning all phases plus the exit ticket or CER task. The structure of the OpenSciEd curriculum is applied only when OpenSciEd use is confirmed.

**While writing.** The integrated lesson plan (`id: teacher_plan`) has a maximum of 5 pages, roughly 2,000 words rendered. It follows the phases of the teacher's original lesson and invents none.

**After generating the default plan.** Claude is to ask the teacher for observation notes, CER samples or exit ticket results from the last lesson. These can replace an assumed misconception with a confirmed one and reveal whether students are stuck at the observation→representation step or the representation→explanation step. According to the reference, formative assessment data rarely inverts the default approach in science but meaningfully sharpens it.